The system prompt of a Claude Managed Agents session gains extra text whenever memory stores are attached. A memory store is the beta feature that keeps text documents across sessions and is mounted as a directory in the sandbox. For every mount, a descriptive note is inserted automatically, and that note points the agent to the place where the store can be found. Amazon Bedrock works differently, since the agent there reaches a store through service-run memory tools and not through a mounted directory.